`plugin_ids` is the array of strings inside `BetaClaudeTagBundlePlugins`, the object that the Claude API's beta Get Bundle Plugins endpoint returns for a Claude Tag Bundle. It lists the identifiers of the Bundle's Plugins in the order the Bundle holds them. For a Bundle that holds no Plugins, the array is empty:

```json
{
  "bundle_id": "capp_011CZkZjLP1cWxj5EtMmdgbq",
  "plugin_ids": [],
  "type": "bundle_plugins"
}
```